**We route Cowork through an LLM gateway. On our `api_request` events, `cache_creation_tokens` is well above zero, but the 5-minute and 1-hour fields both say 0. Is the export broken?**

Probably not. In Cowork's OpenTelemetry export (Team and Enterprise plans), `cache_creation_5m_tokens` is the portion of `cache_creation_tokens` written with a 5-minute cache lifetime, and `cache_creation_1h_tokens` is the portion written with a 1-hour lifetime. Claude Desktop 3.1623.0 and later send both attributes.

When the API response doesn't report that split, both come through as `0`, even if `cache_creation_tokens` is above zero. With an LLM gateway in the path, confirm that it returns the `cache_creation` object inside each response's `usage`.